An engineering director on Claude for Teams has been asking managers, by chat message, who actually uses Claude Code. Her counterpart at a sister company, which pays as it goes through Claude Console, wants to know what each developer uses and spends.

Both questions have an answer in the Claude Code analytics dashboard, though the address and the content depend on the account type. For Teams and Enterprise, the dashboard lives at claude.ai/analytics and reports adoption and contribution metrics along with a leaderboard, which suits the director's question about uptake. For Claude Console, the dashboard is at platform.claude.com/claude-code and reports per-user usage and spend metrics, which is what her counterpart needs. If the Teams director later wants per-user spend, she gets it from the spend report in her organization's analytics settings.